A clinic's office assistant closed the Claude Science window on a Windows PC and tried to remove the program, but the uninstaller wouldn't run.

Closing the window leaves the Claude Science desktop app running, and the uninstaller doesn't run while the app does. She right-clicks the Claude Science icon in the notification area of the taskbar and chooses **Quit Claude Science**. Then she can go to Windows **Settings > Apps > Installed apps** and uninstall **Claude Science**, or run this in a terminal:

```
claude-science uninstall
```

Both routes keep the data. Adding `--purge` to the command would permanently delete it.

The app has closed, with standalone access ending December 16, 2026 (January 8, 2027 for Enterprise). It's no longer offered for download, so it can't be downloaded to install again after removal.